**`/mcp__github__list_prs`: an MCP prompt with no arguments**

`/mcp__github__list_prs` runs the `list_prs` prompt from an MCP server named `github` in Claude Code. It shows how to run an MCP prompt, meaning a prompt that a server exposes as a command, without arguments: type the command on its own and add nothing after it. The command follows the `/mcp__servername__promptname` pattern.

```text
/mcp__github__list_prs
```